To apply a security fix by hand, use one pull request per patch, which lets each change be reviewed and tested on its own. The command takes a form like this one for finding `F1`:

```bash
git -C "$(git rev-parse --show-toplevel)" apply CLAUDE-SECURITY-<timestamp>/patches/F1.patch
```

You don't need to work the command out yourself. The Claude Security plugin in Claude Code puts the exact version in the patch's note, `F<n>.md`, which you should read first and consult again if `git apply` rejects the patch.